**Where did the Claude Code numbers go? (Claude Platform on AWS)**

Teams running Claude Code on Claude Platform on AWS won't find a **Claude Code** page in the Claude Console, since it isn't available on this platform. Their consumption is visible on the general token view, which breaks usage down by model, workspace, and dimension. Allow a few minutes after a request before expecting its data. That view is the **Usage** page.